The privacy-legal plugin in Anthropic's claude-for-legal GitHub repository uses the role a user gives during the `cold-start-interview` setup to set the work-product header and output framing of every skill. When the user is a lawyer, outputs carry the header "ATTORNEY WORK PRODUCT." When the user is a non-lawyer, outputs are framed as research, and attorney-review checkpoints come before legally consequential steps.